**Key normalization ladder in data-consolidate (Claude for Manufacturing)**

Step 4 of `data-consolidate`, a skill in the Claude for Manufacturing plugin in the anthropics/claude-plugins-official repository, normalizes identifiers before plant data is joined. It applies a ladder of rules in a fixed order: trim, case, punctuation, leading zeros, revision suffix. Comparison happens on the normalized form, while the original value is stored verbatim. Every normalization that fires is logged and reportable. The file `reference/join-keys.md` holds the ladder, the six keys and their sources of truth.